**Questions and answers about Addgene in the Claude marketplace**

**Which tools does the Addgene plugin provide?**
There are five. Two names begin with `list_`: `list_plasmids` and `list_viral_preps`. The other three begin with `get_`: `get_plasmid`, `get_viral_prep` and `get_genbank_url`. The Claude marketplace listing presents these tools by name.

**What can someone do with the plugin?**
The plugin is for searching the Addgene catalog, and the things it searches for are plasmids and viral preps. Both categories are reflected in the tool names, each in a plural form paired with `list_` and a singular form paired with `get_`.

**Whose account is involved?**
The user's own Addgene account is the one connected to Claude. The listing's instruction reads, "Connect your Addgene account to search Addgene's catalog for plasmids and viral preps."

**What kind of organization is Addgene?**
Its Claude marketplace listing calls it a nonprofit repository. Plasmids and viral vectors are the holdings named outright, and the description extends to other materials as well.

**Who develops the materials that Addgene holds?**
The listing credits the global research community with developing the plasmids, viral vectors and other materials in the repository. Addgene's own role, in that account, is to serve as the repository for them.